An app that signs people in with Claude (beta) can push its authorization parameters to `https://auth.claude.com/v1/oauth/par`, take the returned `request_uri`, and add it to the authorization URL. This pushed authorization request, or PAR, is the only case in which `request_uri` is sent. Hosting the request at the developer's own URL for `auth.claude.com` to retrieve does not work, which is why the discovery document sets `request_uri_parameter_supported` to `false`.